**Output Validation pattern**

Output Validation is the pattern for checking execution results in the plugin-dev plugin's command-development reference (`plugin-features-reference.md`, anthropics/claude-plugins-official). Its example Claude Code plugin command runs the plugin's build script, located through `${CLAUDE_PLUGIN_ROOT}` (the plugin directory's absolute path). It then checks the exit code, the `dist` output directory and the file count before reporting.

```markdown
---
description: Build and validate output
allowed-tools: Bash(*)
---

Build: !`bash ${CLAUDE_PLUGIN_ROOT}/scripts/build.sh`

Validate output:
- Exit code: !`echo $?`
- Output exists: !`test -d dist && echo "✓" || echo "✗"`
- File count: !`find dist -type f | wc -l`

Report build status and any validation failures.
```